**Second wording, same refusal**

A developer rewrites a prompt that the Claude API declined, sends it again, and sees `stop_reason` come back as `refusal` once more. At this point asking for help is the suggested move. The developer notes the request ID so that it can go into the report, then follows the steps for contacting support at https://support.claude.com/en/articles/9015913-how-to-get-support.